**How many tools come with Unwrap for Claude?**

Unwrap, the customer feedback plugin in the Claude marketplace, lists 24 tools on its page. Among them are `get_started`, `list_views`, `list_feedback_integrations`, `plot_chart` and `leave_feedback`. The list begins with `list_views` and ends with `find_focus_areas`. The other names in it refer to segments, filters, groups, feedback entries, documentation and focus areas, and two more are `query_support_iq` and `query_manual_qa`. The listing gives each of the 24 tools by name only, without a description or parameters.